**Hosting the Slack data analyst bot outside a notebook**

A host for the Claude Cookbook's Slack data analyst bot, which runs on Claude Managed Agents, must be able to keep a WebSocket connection open for a long time. Slack's Socket Mode delivers events over that connection, so no public URL is needed. Move the notebook's Python code into a `.py` file and run it on such a host. The last line blocks while the bot listens (in the notebook, the interrupt button stops it), and that line is the `start()` call on `SocketModeHandler`.

```python
SocketModeHandler(app, os.environ["SLACK_APP_TOKEN"]).start()
```